**My alerting rule greps log text. What exact message and HTTP status come with `repository_not_available` in the Claude Tag API?**

The status is `400`, as for every repository error in the Claude Tag API (in beta, for Claude Enterprise organizations only). The message reads:

```text
an entry names nothing that Claude's GitHub App reaches in a GitHub organization connected in claude.ai; `details.repositories` lists each one
```

The trigger is an added repository entry, meaning an entry in your request that a current read doesn't show in the same list. When such an entry names nothing that the GitHub App reaches in a connected GitHub organization, the API returns this error. The code itself arrives in `error.details.error_code`, and the offending entries arrive in `error.details.repositories`.